**Joining groups to roles and sorting them by origin**

A report that shows each group beside its role names and its origin can start from the records that List Compliance Groups returns in the Claude Compliance API. Those records include an `rbac_group_...` `id`, `name`, `description`, `created_at` and `updated_at`. For role names, match the IDs in the group's `roles` array against List Compliance Roles. For origin, one field separates groups made by hand in claude.ai (`direct`) from groups that an external identity provider syncs over SCIM (`scim`), and that field is `source_type`.